# Design note: querying tool spans across mixed Claude Code versions

A fleet may run several Claude Code versions, and attributes on its OpenTelemetry trace spans (beta) have different minimum versions. Queries should expect gaps on older clients.

| Minimum version | Span | Attributes |
| - | - | - |
| v2.1.268 | `claude_code.tool` | `bash_command_class`, `bash_argv0` |
| v2.1.300 | `claude_code.tool` | `anthropic.mcp.server.name`, `gen_ai.tool.name` |
| v2.1.346 | `claude_code.tool.blocked_on_user` | `tool_name`, `tool_name_safe`, `tool_use_id`, `gen_ai.tool.call.id` |
| v2.1.346 | `claude_code.tool.execution` | `tool_name`, `tool_name_safe` |

**Join key.** Use `tool_use_id`. It holds the id of the model's `tool_use` block, or an ID that Claude Code creates when code makes the call in Code Mode. The `claude_code.tool` and `claude_code.tool.execution` spans both carry it, along with the identical `gen_ai.tool.call.id`, and it matches the value in `tool_result` events, `tool_decision` events, and hook payloads. The permission-wait span, `blocked_on_user`, has it only from v2.1.346.

**Tool names on child spans.** From v2.1.346, both child spans copy the names from their parent `claude_code.tool` span. For earlier versions, read the name from the parent.

**MCP breakdown.** An MCP tool is named `mcp__<server>__<tool>`. `anthropic.mcp.server.name` gives the `<server>` part and `gen_ai.tool.name` gives the `<tool>` part. For any other tool, `gen_ai.tool.name` equals `tool_name`.

**Bash breakdown.** Both Bash attributes look past wrappers such as `sudo` to the first program. `bash_argv0` names it (`git`, for instance) and `bash_command_class` places it in a fixed category such as `vcs` or `package_manager`. Dashboards need an `other` bucket for unlisted programs on either attribute, plus `unparsed` on `bash_command_class` for lines that can't be parsed.